**Q: One of our teams runs Claude Code through Amazon Bedrock, and another goes through an LLM gateway set with `ANTHROPIC_BASE_URL`. Can either use `claude --cloud`?**

The Bedrock team can't, but the gateway team may be able to. The `--cloud` flag, which starts or messages Claude Code cloud sessions, requires a claude.ai account. It isn't available when Claude Code is configured for Amazon Bedrock, Google Cloud's Agent Platform, or another third-party provider.

An LLM gateway configured only through `ANTHROPIC_BASE_URL` is not treated as a third-party provider for this check. Those users still have to sign in:

```bash
claude auth login
```

One more condition applies to anyone using the flag: your organization's `allow_remote_sessions` policy must be enabled.